**Q: We've configured a `processWrapper` launcher in Claude Code's managed settings. How do we get Claude Desktop's Code sessions to start through it?**

Use `claudeCodeProcessWrapperEnabled`, which Claude Desktop v4.23118.0 (2026-11-05) added for third-party deployments. It starts Code sessions through the `processWrapper` launcher in Claude Code's managed settings, either on the device or on the SSH host. Your launcher must supply the inference credential, so confirm that it does before you turn the setting on. Coverage also has limits: the launcher is not used for sessions that run on Windows, for sessions in WSL, or in Cowork.